**Retry list for marketplace validation, please**

*Just need the codes where running it again could help.*

These report codes from the Claude Enterprise Plugins API mark transient conditions, where the same validation request might succeed later. As a Python set:

```python
TRANSIENT = {
    "marketplace_host_rate_limited",
    "marketplace_host_server_error",
    "marketplace_host_timeout",
    "marketplace_host_unreachable",
    "marketplace_repo_access_denied",
    "marketplace_sync_transient_fetch_budget_exhausted",
    "marketplace_validate_network_error",
    "marketplace_validate_deadline_exceeded",
}
```

The last one, reported when validation does not complete within 120 seconds, is only usually transient, so don't retry it forever. These codes arrive inside the report rather than as HTTP errors. Space out your retries too, because `validate_repository` and `validate_archive` together are limited to 10 validations a minute per organization.